**Q: Does resuming paused turns work identically everywhere, or are there gotchas with other Claude features?**

There are feature-specific rules. Resumable Messages (a Claude API beta, header `resumption-2026-10-08`), which continues a paused turn in a later request, has its own rules in four areas: the SDK, tools, message threads and the Message Batches API. Check the rules for each one you use.

Two examples show why. The SDK's streaming helpers move an incomplete block from `content` to `incomplete_content`, while a raw stream doesn't fill that field. With tools, when a response has no `available` token and stops at `tool_use`, add its `content` to the turn's `assistant` message, and remember that earlier responses can have tool calls too.

Platform limits apply as well. On Amazon Bedrock the beta isn't available in AWS GovCloud, and `bedrock-runtime` supports it through InvokeModel only, not Converse.